**Two out of three: a model-graded example**

A score of roughly 66.67% on three questions means that two answers were labeled 'correct'. This was the outcome when a small eval of open-ended questions was judged by a model against written criteria, with no person doing the scoring. The figure measured the answers being tested. It came from the Claude-based grader in "Building evals", a Claude Cookbook recipe published March 3, 2024, which offered the run as an example of highly accurate analysis and grading that spares human effort.